**Decision guide: which Claude Cowork task matches your need?**

Claude Cowork, where you hand tasks to Claude and review the results, comes with a set of example tasks. Each one ends in a specific deliverable, so the quickest way to choose is to start from what you want to have in hand.

| If you need this | Try this Cowork task | What comes back |
|---|---|---|
| To get up to speed on an account | Account research | A one-page brief on what changed and where you fit |
| To see how an account is doing | Account tracking | Account health in green/yellow/red, with this week's two moves |
| To answer an ad-hoc data question | Answer the ad-hoc data question | The query, the chart, and the plain-English answer |
| To tidy up rough campaign notes | Build a campaign brief | A formatted campaign brief |
| To serve several audiences from one page | Adapt a standard textbook page to every reading level | A finished file for each audience |

The two account tasks are easy to confuse. Choose account research when the question is what has changed and where you fit, which suits a salesperson looking into any account before the first call. Choose account tracking when the question is about health, since it answers with a color rating and two moves for the week.

The textbook task depends on close reading. Claude Opus 5.5 reads a single source page in detail and produces a separate finished file for every audience that needs one. In the example, one textbook spread is turned into a slide deck plus reading handouts at three levels.